Observability for developers building connectors is a feature Anthropic announced for Claude apps on June 8, 2026. Connectors are built on the Model Context Protocol (MCP), and published ones are listed in Claude's directory. The announcement covered two capabilities. Developers can monitor how their connectors perform across Claude products, and they can submit connectors to the directory in-app, from within Claude itself.